**Worked example: filling in the primary row for a drug and for a device**

Consider two hypothetical protocol writers using FDA-Clinical-Protocol-Template.md, the NIH/FDA template in the clinical-trial-protocol skill of Anthropic's anthropics/healthcare GitHub repository. Each must state a primary objective and a primary endpoint, meaning the measurement that addresses that objective.

The first writer is preparing a Phase 3 drug trial designed to establish efficacy. She begins with the primary objective, because the template treats it as the main question and says it generally drives statistical planning, such as the sample size calculation that provides appropriate power for statistical testing. Her objective is to demonstrate effectiveness, which the template notes is often a primary objective in Phase 2 and 3 trials.

She has two candidate endpoints. The template's test for an efficacy trial is that a primary endpoint should measure a clinically meaningful therapeutic effect or should have demonstrated ability to predict clinical benefit, and both candidates pass. She still names only one, since the template says there should generally be just one primary endpoint that gives a clinically relevant, valid and reliable measure of the primary objective, and additional ones may require adjusting the sample size calculations and p-value threshold. She specifies it clearly and defines its importance and role in the analysis and interpretation of results, because it is the basis for concluding that the study met its objective (e.g., "the study wins").

The second writer is planning a medical device trial and wants one primary endpoint for safety and another for effectiveness. The template allows for this situation. After its warning about additional primary endpoints it adds that "this is not always the case," and it observes that many device trials have primary endpoints for both safety and effectiveness.